Before volunteering to help, an instructional coach with little programming background wants to know how much software she must install to work on the lesson-planning skills in Claude for Teachers. She expects a long list of tools and versions.

The list is empty. The CONTRIBUTING.md of the GitHub repository anthropics/k12-teacher-skills, which holds the source code and evaluation framework for those skills, gives its prerequisites as "None." Development setup is a single command that copies the repository to her computer:

```
git clone https://github.com/anthropics/k12-teacher-skills
```

No further setup step is listed. Once the clone finishes, she has a local copy of the repository, including skills such as `k12-lesson-plan-creation` and `k12-lesson-differentiation`, and can begin reading or editing them.